An Organization Admin who opens the Claude Console's Data retention page to set up a customer-managed encryption key (CMEK) on Claude Platform may find no place to add one. The fix is the dropdown menu at the top: choosing **Organization** there brings up the missing part of the page. That part is titled **Encryption keys**, and it can also be reached at platform.claude.com/data-controls/retention#encryption-keys when you're ready to register a Google Cloud KMS key.